Someone who has the computer use reference implementation open in its web interface and wants Claude to work with `computer_toolset_20260801` starts by picking a compatible model, such as `claude-opus-5-6`. Some models leave no alternative: Claude Opus 5.5 on the Claude API accepts only this toolset and returns a 400 error for earlier versions. With the model set, the toolset is then chosen in the sidebar, under **Tool Versions**.